Priya has just taken over infrastructure work at a logistics startup, and she wants Terraform to show her every rule that lets outside identity tokens be exchanged for Anthropic access tokens. She only needs to read them, not change them.

The Anthropic Terraform provider, installed from `anthropics/anthropic` and currently in public beta, has a data source for this: `anthropic_federation_rules`. It lists federation rules, each of which accepts tokens from an issuer and mints access tokens, in a read-only attribute list called `items`. Because the provider is beta software, breaking changes may later require updates to her configuration.

```hcl
terraform {
  required_providers {
    anthropic = {
      source = "anthropics/anthropic"
    }
  }
}

data "anthropic_federation_rules" "all" {}

output "rules" {
  value = data.anthropic_federation_rules.all.items
}
```